A tutoring agency manager is behind on replying to parents. She doesn't want to set up another integration today and wonders whether declining one will stall her whole setup.

Branch B of the smb-onboard example, from Anthropic's Small Business plugin, shows onboarding continuing after that choice. For a customer follow-up headache, Claude names functions rather than platforms: "the two pieces I'd want are a CRM and your inbox." The made-up owner, Dev, uses Pipedrive, which has no Cowork connector, and picks working from a CSV export over a Zapier connection. Claude accepts this: "No problem — say "connect Pipedrive" whenever you want it."

It then moves on to email, so it can surface customer threads waiting on a reply and draft replies. Dev names Gmail, connects it in about 2 minutes, and Claude starts pulling the three oldest unread customer threads.